Pulling every staff member's old web app conversations out in one administrative step is not possible in Claude for Government. The work falls to individuals: a user signs in with their work account and imports the conversations that belong to them. That per-user process is the Claude for Government Web import, which copies data from the retired Claude for Government Web into Claude Desktop.